**Valid `scope` values for a billing authorization request**

`billing:attribution` and `billing:attribution offline_access` are the two `scope` strings that an app sends to request a billing connection in Claude Platform OAuth. The first lets the app bill a customer's Claude organization for Claude API requests made at that customer's direction. The second grants the same ability and adds a refresh token. On a billing connection, `offline_access` is never sent by itself.

```
scope=billing:attribution
scope=billing:attribution offline_access
```

Claude Platform OAuth is a Beta Service: its endpoints, parameters, and behavior can change, and it might not be suitable for production use.